**Q: How should a Java service wait for a Claude batch to wrap up before reading anything?**

Poll it. A batch in the Message Batches API is finished once its processing status is `MessageBatch.ProcessingStatus.ENDED`, so sleep, fetch the batch again, and test for that value:

```java
while (!batch.processingStatus().equals(MessageBatch.ProcessingStatus.ENDED)) {
    Thread.sleep(60_000);
    batch = client.messages().batches().retrieve(batch.id());
}
```

Two details matter. In the Java SDK, `processingStatus()` returns a class and not a Java enum, so the comparison uses `equals`, not `==`. The loop also reassigns `batch` from `retrieve(...)` on every pass, so each check sees the current state. The `60_000` milliseconds make it check once a minute.